Daniel wrote a deployment script for a media startup that checks whether the company's trace collector can be reached from the Claude API. The script passes every time, even on a day when he knows the collector is rejecting requests. It only looks at the HTTP status.

The cause is how the test call in the Claude API's beta Telemetry Destinations endpoints reports its outcome:

```
POST /v1/organizations/telemetry_destinations/{destination_id}/test
```

The response is 200 whether or not the destination answered with a 2xx status. The outcome is in the response's `result`, a `BetaTelemetryDestinationTestResult`. It has the type `success`, or the type `failure` with the reason in `error`. Daniel's script should read the type of `result` and print `error` when the type is `failure`.